**A flaw turns up in a settled extension**

Ingrid, an independent security researcher, finds what looks like a vulnerability in a Stable Model Context Protocol (MCP) extension. She knows that Stable extensions change only when a new core protocol revision is released, and she wonders whether the project has any other way to respond.

It does. Under SEP-3392, "Extension Lifecycle" (created 2026-09-25, Final), the Core Maintainers keep the authority to archive an extension at any stage, and a reported vulnerability is the example given for using it. The power covers Experimental, Beta and Stable extensions equally.

Archiving is one of the lifecycle's security controls, alongside disabled-by-default extensions and the SEP reviews for Beta and Stable entry. For teams adopting an extension, it means that even the Stable stage does not remove the possibility that the Core Maintainers archive it.